**Host control methods on `ZoomMtg` (Zoom Meeting SDK Web Client View)**

`makeHost`, `makeCoHost`, `withdrawCoHost`, `expel`, `putOnHold` and `admitAll` are host controls on `ZoomMtg`, the global object of the Zoom Meeting SDK Web Client View. `makeHost` and `makeCoHost` give the user named by `userId` the host or co-host role, and `withdrawCoHost` removes a co-host. `expel` removes a participant. `putOnHold` takes `bHold: true` alongside `userId`, and `admitAll({})` admits everyone from the waiting room.

```javascript
ZoomMtg.makeHost({ userId });
ZoomMtg.makeCoHost({ userId });
ZoomMtg.withdrawCoHost({ userId });
ZoomMtg.expel({ userId });
ZoomMtg.putOnHold({ userId, bHold: true });
ZoomMtg.admitAll({});
```